**Q: The summarized messages get thrown away once the compaction block arrives, so I can tidy them up while the summary is running, right?**

Leave them untouched. With Claude API on-demand compaction (beta `compact-2026-09-04`), it's true that nothing before the `compaction` block is sent once you adopt it. However, the kept turns, the ones you append while the summary is being written and retain afterward, are still checked against the summarized messages as they stood when you sent the compaction request.

So do not edit those messages between sending the compaction request and adopting the block. Keep taking turns against the full, unchanged history, and drop the summarized messages on the first request after the block arrives.